# File tools and shell commands: how Code sessions obey folder limits

In a Code session of Claude Desktop on 3P (third-party), Claude reaches files in two ways: through its file tools and through shell commands. Two managed-configuration keys limit that access, and both bind shell commands less tightly than file tools.

The first, `allowedWorkspaceFolders` (since 1.2581.0), names the folders Claude can use. Each is readable and writable unless its `mode` is `ro`. With the key unset every folder is allowed, and with an empty array none is. Setting the key also switches on Claude Code's sandbox for shell commands on macOS, and on Linux and WSL2 where the programs bubblewrap and socat work. Inside that sandbox most writes outside the list are refused, but most reads go through. On other systems, Windows among them, only file tools follow the list.

The second, the boolean `blockReadsOutsideWorkingDirectories` (since 1.46388.1), deals with reads. File tools refuse most reads outside the session folder and the allowed workspace folders, in every mode. For shell commands the result depends on the sandbox:

- Where Claude Code's sandbox runs, most reads in user folders are refused.
- Where it does not, Claude Code asks when it spots such a read, unless Auto mode's check runs on Anthropic's API and makes the decision.

Claude Code cannot see what a script or program reads.

Several gaps remain with the read block on. Users can re-open folders, even their home folder, in their Claude Code settings. Git configuration stays readable and can contain credentials. For both keys, Claude Code managed settings usually win unless they set `parentSettingsBehavior: merge`.